A market research product uses Claude Opus 5.6 for long industry reports and Claude Sonnet 5.6 for appendices. Both outputs overrun a single request. The architect is comparing four cloud options and wants one where unfinished responses can be continued.

The relevant feature is Resumable Messages (beta, header `resumption-2026-10-08`), in which a resumption token lets a later request finish a paused turn. Support across her four candidates looks like this:

| Platform | Claude Opus 5.6 | Claude Sonnet 5.6 |
| --- | --- | --- |
| Amazon Bedrock | Not listed | Not listed |
| Amazon Bedrock (bedrock-runtime) | Not listed | Not listed |
| Claude Platform on AWS | Listed | Listed |
| Microsoft Foundry (hosted on Azure) | Not listed | Listed |

Claude Platform on AWS is the only one of the four that covers both models. Microsoft Foundry (hosted on Azure) would serve only the Claude Sonnet 5.6 appendices.